"Skill sharing" and "Share with groups" are org-level switches that control skill and plugin sharing for Claude Cowork. Both appear on the same Organization settings page as Publishing, the setting for submissions to the organization's library, which admins can find by searching for "Publishing". "Share with groups" is off by default. In organizations that use custom roles, those roles decide who can share.